An ML engineer ran each agent setup twice, got different scores each time, and has been averaging them on a calculator before working out savings by hand.

The `results_table()` helper, defined in the Python notebook of the Claude Cookbook guide "Cost Optimization on the Claude API", does that arithmetic. It takes rows of `(label, trials)`, where each trial is a dict with `correct`, `n`, `per_task` and `turns`. It averages pass rate, cost per task and request count across a configuration's trials. These numbers are invented:

```python
rows = [
    ("baseline", [{"correct": 9, "n": 10, "per_task": 0.20, "turns": 40},
                  {"correct": 10, "n": 10, "per_task": 0.20, "turns": 44}]),
    ("cached", [{"correct": 9, "n": 10, "per_task": 0.15, "turns": 42}]),
]
results_table(rows)
```

Order matters, because the first row is the cost baseline. Every other row's cost change appears as the percentage `cost / base - 1`, so "cached" shows -25% here.